**Unset `inferenceModels` and sub-agent tier aliases**

`inferenceModels`, when left unset in Claude Desktop on 3P (third-party inference) with Amazon Bedrock, allows a sub-agent to change inference-profile prefix. The prefix is the leading part of a profile ID, such as `us.`, `eu.` or `global.`. A sub-agent can ask for a model by a tier alias such as `opus`. If the account lists no profile with the session's prefix for that model, the sub-agent uses another profile for the model.